Before a planning meeting, Priya, who leads growth at a tea subscription company, needs answers to three plain questions. Which parts of her Omnisend marketing are paying off? At what point do customers lose interest and leave? What should her team fix first?

Those are the questions that Omnisend MCP is presented as handling. According to its listing in the Claude marketplace, users can "Ask what’s working, where customers drop off, and what to improve next." The listing pairs this with the ability to explore Omnisend data directly from Claude, so Priya's questions concern her own Omnisend marketing. After adding Omnisend MCP to Claude from claude.com/marketplace/plugins/omnisend-mcp, she can put the three questions to Claude in turn: what is working, where customers drop off, and what to improve next.